While browsing a long prompt catalog through his Model Context Protocol (MCP) client, Oleg hits an error on page four. The bookmark value that fetched this page earlier is now rejected by the server. His workaround is to keep pages one to three, skip the failure and hope it clears.

MCP proposal SEP-2549 (created 2026-04-09, Final) prescribes a full restart instead. Paginated list results include `nextCursor`, the cursor a client uses to get the following page, and each page is cached separately. If a cursor becomes invalid, for example when the server returns an error for a previously valid cursor, the client SHOULD discard all cached pages and re-fetch from the beginning. Oleg rewrites his handler to drop every stored page of that list and call `prompts/list` again without a cursor. The proposal records the design as accepted; the current MCP specification is the authority on requirements.